Diego's Ruby assistant for a property management office contains a long hand-built loop that runs each tool Claude asks for. He would like the library to help with that, and he also wants to give Claude reusable know-how for the office's recurring paperwork. His installed version is 1.11.0.

Two autumn 2025 releases of the Anthropic Ruby SDK (anthropic-sdk-ruby) are relevant. Version 1.12.0 (2025-10-16) added support for Agent Skills, the fit for the reusable know-how. Version 1.14.0 (2025-11-07) added a run-tools implementation, which is what to look at in place of his own loop.

Version 1.11.0 has neither. Upgrading to 1.12.0 brings only Agent Skills support, so Diego should go to 1.14.0 or later to get both.